**Questions about dropped and silent connections in Claude Code**

*Claude Code printed `API Error: No response from API`. Must I paste my long prompt again?*
No. The prompt remains in the conversation, so `try again` is enough. An error that keeps returning should be handled as a network or proxy problem.

*The reply started and then froze. Is that the same deadline?*
It is a different one. The first-byte deadline governs only the wait for response headers. The byte-level watchdog begins once the headers are in, and silence after that point falls under the stalled-stream rules.

*Can a small `API_TIMEOUT_MS` affect the first-byte deadline?*
Yes. A positive `API_TIMEOUT_MS` caps both the first attempt's wait and the retry's wait at one second below its value, and a positive setting under 11 seconds disables the deadline.

*My laptop slept during an answer. What will I see?*
The message is `Your computer went to sleep mid-response. The response above may be incomplete.` After the machine wakes, Claude Code considers the connection broken and stops reading from it.

*How does `Connection lost mid-response` differ from `Server error mid-response`?*
The first points to the link: it dropped, or a proxy or gateway ended the body cleanly before the response was done. The second is an overloaded or 5xx error raised mid-stream, and it needs v2.1.199 or later, since prior versions discarded the partial output and failed the turn.

*A colleague sees `Connection closed mid-response`. Is that another error?*
It is the wording that versions before v2.1.227 used for `Connection lost mid-response`. Those versions likewise printed `Response stalled mid-stream` where newer ones print `The response stopped arriving`.